**Background agents skip the corporate launcher**

Some organizations find that the sandboxing, network controls, or credential injection applied by their corporate launcher never takes hold in Claude Code background sessions such as `claude agents` or `--bg`. This happens when the launcher is a wrapper positioned ahead of `claude` on `PATH`. No `PATH` lookup occurs for these sessions, so the wrapper is never found. The cause is the fixed path from which the background supervisor and its worker processes start Claude Code, and the `processWrapper` setting is the way to apply a launcher to them.